**Q: If I feed my own sample test cases into the Cookbook generator, won't I just get near-copies back?**

The instructions aim to avoid that. When you pass examples, the Claude Cookbook's synthetic test data notebook uses a meta-prompt (the prompt asking Claude for a new test case) that treats them as a guide to a distribution. Claude is told to use them to acquire a sense of the statistical distribution they are drawn from. It should then write a new example from that same distribution, but one "sufficiently different from the examples that it provides additional signal." The prompt itself calls this a tricky balancing act. This wording appears only in the with-examples version, which `format_prompt_template_for_synth_evals` selects when its `examples` argument is non-empty.